**Changing Grafana notification routing safely**

Editing how Grafana routes notifications is an all-at-once operation over HTTP: the write call replaces the entire routing tree with what is sent. For that reason the current tree should be fetched before anything is written back. The grafana-api skill, part of Anthropic's `grafana` plugin in claude-tag-plugins, states the warning as "PUT replaces the whole tree — GET first." The endpoint for both steps is `GET/PUT /api/v1/provisioning/policies`.